Interviewers keep asking a product designer about one project in her portfolio, a clinic booking tool. On the page Claude built for her, it gets the same short showcase as everything else, so she has been emailing a separate slide deck to tell the whole story.

A follow-up prompt in the same conversation lets Claude expand a single portfolio project into a full case study page, a deep dive that shows the complete design process. She names the project and lists what the page should include: the problem, research phase, design process, iterations, the challenges faced and how they were solved, and measurable impact. She also asks Claude to add sections for wireframes, user feedback, and lessons learned.